**`ContentBlock.Type` in C# SDK v13**

`ContentBlock.Type`, like `RawMessageStreamEvent.Type`, is the `Type` property of a union class, a class that holds one of several variants. In v13 of the Claude API C# SDK it is an `ApiEnum<string, T>`, where `T` is a new enum with a member for each variant, such as `ContentBlockType`. In v12 it was a `JsonElement`. `block.Type.Raw()` gives the string, even one for which this SDK version has no enum member.

```csharp
// Before (v12)
if (block.Type.GetString() == "tool_use") { }

// After (v13)
if (block.Type.Value() == ContentBlockType.ToolUse) { }
```